A student's script that calls `claude -p` stops working and prints several lines about a damaged file. He is about to reinstall everything, but the output already holds the fix:

```text
The corrupted file has been backed up to: /home/user/.claude/backups/.claude.json.corrupted.1793664000000
A backup file exists at: /home/user/.claude/backups/.claude.json.backup.1793660400000
You can manually restore it by running: cp -f "/home/user/.claude/backups/.claude.json.backup.1793660400000" "/home/user/.claude.json"
```

Claude Code couldn't parse `~/.claude.json`, which contains account details, MCP servers and per-project state. When it finds a backup, the output says where the corrupted file was saved, names the `.claude.json.backup.<timestamp>` file, and prints a `cp -f` line that copies the backup back. He runs the line from his own output in his terminal. On Windows, he would run it in PowerShell.